A team setting up a monorepo does not have to pick a single technique or adopt everything at once. It could add per-directory CLAUDE.md files and `Read` deny rules, then also use `worktree.sparsePaths`, without one cancelling another. That freedom exists because Claude Code's large-codebase settings are independent and stack as layers. The same is true of the rest of the set: `claudeMdExcludes`, code intelligence plugins, `--add-dir` or `additionalDirectories`, per-directory skills, and plugins. Fit with the repository decides which ones to use.